**Letting the model run `/init`, `/review`, or `/security-review` in Claude Code**

Built-in slash commands like `/init`, `/review`, and `/security-review` became available to the model itself on April 14, 2026, when Claude Code 2.1.108 shipped. From that release, the model was able to find such commands and call them. The mechanism that gave it this discovery and invocation was the Skill tool.